Claude Models on Google Cloud comes in an Anthropic managed form and a Google managed form, and a single link reaches both of them in the same project. To let approved Anthropic programs apply on these platforms, an organization links the Google Cloud project itself to its Anthropic organization. The result is a linked cloud account, meaning a project whose administration the organization has proved. Setting up the Anthropic managed platform after linking calls for a refresh, which links its new Claude Platform organization.